Google Docs Skills - Automations.app, a plugin of 12 Google Docs skills made by Automations.app, appears in the Claude marketplace with the developer tier "Verified". The marketplace explains the label this way: "Verified plugins come from developers whose identity Anthropic has verified." The tier as defined is a statement about the identity of the plugin's developer, and Anthropic is the party that does the verifying.